**The `environment_id` parameter of Create Deployment**

`environment_id` is a required string in the body of `POST /v1/deployments`, the Create Deployment endpoint of the Claude API's beta Managed Agents. It holds the ID of an `environment`, the object that defines the container configuration for sessions created from the deployment. Its length must be at least 1 character and at most 128 characters.

```json
"environment_id": "ENVIRONMENT_ID"
```